A tabletop campaign planner ships without a contact link. Game shops pay for its AI features through their own Claude organizations, so the developer assumed that a shop puzzled by a charge would sort it out with Anthropic.

Under Linked billing, the beta Claude Platform OAuth feature behind that arrangement, the app's operator supports its customers for everything about the app, and Claude usage billed to them is part of that. What Anthropic provides to these customers is limited to two pages in their Claude Console: the approval page, where they approve the app, and the Linked platforms page. Every other question about the app comes to the developer. The planner needs a visible way to reach the developer, such as a support address beside the link button, and customers should be told about it.